# Triage script for an internal support desk: "The Compliance API says 401"

Ask these questions in order when a developer reports a 401 from the Claude Compliance API.

**1. Did the request use an API key or an access token?**
A flagged message read can authenticate with an access token and no key. For that request, a 401 means the token is invalid, expired or revoked, and the key questions below do not apply.

**2. Does the message read `API key is invalid.`?**
The value sent does not correspond to a usable key, for instance because it was truncated or altered in storage. Have the developer compare what the client sends with the secret saved when the key was created. If the saved copy is the wrong one, go to question 4.

**3. Was the key only disabled?**
Then it can be re-enabled. Ask for the key's prefix and route the request:

| Key | Where it is re-enabled |
| --- | --- |
| Compliance Access Key, `sk-ant-api01-...` | claude.ai, **API** under **Organization settings**, at `claude.ai/admin-settings/api-access` |
| Console Admin API key, `sk-ant-admin01-...` | Claude Console, at `platform.claude.com/keys/admin-keys` |
| Key that works across all organizations, when the parent organization is enrolled in Centralized Management | `admin.claude.com/api-keys`, by a parent organization owner |

**4. Is a new key the only option?**
It is when any of these holds:

- The key was deleted, since deletion can't be undone.
- The key has expired.
- The stored secret is wrong, since the full secret is shown a single time.

After the key is re-enabled or replaced, the developer resends the request. Sending it again with the unchanged credential does not clear a 401.